**Rules for `custom_id`**

`custom_id` is the ID that you assign to each request in a Message Batch on the Claude API, and it is returned with that request's result. Any value works if it meets three rules: it is unique within the batch, it is 1 to 64 characters long, and it contains only letters, numbers, hyphens and underscores. The easiest choice is the ID that the item already has. For a support ticket, `tkt-20931` makes the result point straight to its ticket.